**SEP-2663: status and authority**

SEP-2663, titled Tasks Extension, is a Model Context Protocol (MCP) proposal on the Extensions Track. It was created on 2026-04-27 by Luca Chang and Caitie McCaffrey on behalf of the Agents Working Group, and its status is Final. The document is kept as a historical record of the design as it was accepted, so protocol changes made after finalization do not appear in it. Authoritative requirements for MCP tasks come from the current MCP specification and its changelog.